A procurement analyst named Aisha is curious whether a vendor's stance on ethics ever really decides an AI purchase, or whether buyers only look at capability. She searches for an executive who said which factor mattered.

Ben Chan, Chief Operating Officer at the data analytics and AI consultancy Quantium, addressed this in Anthropic's case study. Of Claude, he said: "It processes complex information quickly while protecting sensitive data." He described Claude as pairing strong analytical capabilities with careful attention to security and ethics. Chan then named a factor he called crucial in the decision: "The alignment between Anthropic's focus on responsible AI development and our own ethical standards was crucial in our decision." By Chan's account, then, Quantium counted that shared outlook alongside speed and data protection when it selected Claude.